A QA tester at an online language school is working through a test plan for the school's embedded classroom, one browser at a time. On Firefox, three checks fail: the video path that passed on Chrome is absent, the sound from a shared tab never reaches the other side, and the feature meant to keep the screen from dozing off does nothing. She needs to know whether to file bugs.

According to the browser-support reference in the Zoom plugin for Claude, all three are known Firefox limitations of the Zoom Meeting SDK for Web. Firefox has no WebRTC video because it uses a different implementation, no tab audio sharing, and no Stay Awake feature. Sending and receiving audio, receiving 720p video and virtual backgrounds are still marked as supported on Firefox, so she can record the three failures as expected behavior.